**Will a session stop if a vault holds a revoked or mistyped token?**

It keeps going. Claude Managed Agents (beta) stores vault credentials exactly as you provide them and does no validation until session runtime. A bad value is accepted when you create the credential, and the problem appears only once the session uses it, as an authentication error or a downstream error from the service. That error is emitted, but it doesn't block the session from continuing.

In practice, don't treat a running session as proof that its credentials are good, and watch for those emitted errors. You also can't inspect the stored value afterward, because fields such as `token`, `access_token` and `secret_value` are write-only and never returned in API responses.